After a week of leave, the office manager of a dental practice came back to hundreds of messages. Some could be archived, some needed a reminder later, and several belonged to the receptionist or the billing clerk rather than to her.

Sorting like this is what the Spark plugin, listed in the Claude marketplace, calls triage. Through it Claude can archive, pin, snooze, move and label messages, mark them as done, share them with the team, and assign or delegate them. So the manager could ask Claude to snooze supplier quotes, archive newsletters and assign insurance questions to billing. The catch is permission: triage works only where write access has been enabled for that account or shared inbox, which she does in Spark Desktop > Settings > AI Agents.